**Q: The estate brief turned up several flags for one of my households. How do those get turned into to-dos in my CRM?**

Step 8 of the estate-and-tax-brief skill in Anthropic's Claude for Financial Advisors plugin, titled "Write Follow-Ups Back to the CRM," covers this. A flag is an item the brief surfaces for your attention, such as an unfunded trust, a titling mismatch or a beneficiary gap. Claude is told to draft one CRM task for each flag. Every draft has a description, a priority and a suggested owner, who is either you as the advisor or the household's estate attorney. Claude then shows you the full draft list before creating anything, so the tasks remain drafts until you have seen them.